**Database password and `pg_dump` version for a Kubernetes backup**

*Question:* First time upgrading self-hosted Claude Managed Agents on Kubernetes. I want to test the database dump tool before the big night, but nobody remembers the password. Where is it kept, and what should I be checking?

*Answer:* With the default install, the database password is in the Kubernetes Secret named `cma-server-db`. Use it to confirm that `pg_dump` can connect to your database from the machine where you'll run the upgrade. Next, compare versions. Your `pg_dump` needs the same major version as the database server, which is 16 or later. A mismatch can make the restore fail, and a restore may be your way back, since the upgrade to 0.20.0 includes a schema migration that can't be undone.